Any one working region is enough for a voice-chat app's status helper. The developer currently pings all regions up front and hands Claude the complete list, even when the first one is fine.

The early termination pattern of programmatic tool calling avoids the extra checks. Claude writes Python that calls the developer's `check_health` tool within a code execution container, which needs tool version `code_execution_20260120` or later:

```python
endpoints = ["us-east", "eu-west", "apac"]
for endpoint in endpoints:
    status = await check_health({"endpoint": endpoint})
    if status == "healthy":
        print(f"Found healthy endpoint: {endpoint}")
        break  # Stop early, don't check remaining
```

When `status == "healthy"`, the code prints the endpoint and calls `break`. If `us-east` passes, `eu-west` and `apac` are never checked. To allow this, the tool definition includes `code_execution_20260120` in `allowed_callers`.